# Worked example: spawn, check, collect, dismiss

The async subagents demo in the Claude Cookbook's async multi-agent orchestration recipe uses the Anthropic Python SDK and `asyncio` with `claude-opus-4-8`. No team exists at the start. A lead agent builds one at run time with three custom tools, `create_subagents`, `get_status` and `kill_subagents`, and it also holds the messaging tools `send_message` and `wait_for_message`.

The helpers need something to do, so the demo gives them a trivial client-side tool in place of domain logic:

```python
SLEEP = {
    "name": "sleep",
    "description": "Sleep for the given number of seconds, then return.",
    "input_schema": {
        "type": "object",
        "properties": {"seconds": {"type": "integer", "minimum": 0, "maximum": 10}},
        "required": ["seconds"],
    },
}

async def dispatch_sleep(block) -> str:
    s = int(block.input["seconds"])
    await asyncio.sleep(s)
    return f"slept {s}s"
```

The lead's task asks for three helpers that sleep 1, 2 and 3 seconds. The steps go as follows.

1. **Spawn.** The lead calls `create_subagents`. In the published run, the result read `spawned: helper1, helper2, helper3`.
2. **Check.** While the helpers are busy, the lead calls `get_status` with an empty input. The tool lists every helper except the lead as `name: status`, where the status is active, idling, done or crashed. All three showed `active` in the published run. Before any spawn, the answer would be "(none)".
3. **Work and report.** Each helper calls `sleep`, gets a result such as `slept 1s`, and sends the lead a message such as `done, slept 1s`. It then calls `wait_for_message` in case more instructions follow.
4. **Collect.** The lead blocks on `wait_for_message`. In the published run it did so three times and received one report each time, from helper1, helper2 and helper3 in that order.
5. **Dismiss.** The lead passes all three names to `kill_subagents` and finishes with a one-line summary.